When a Slack channel has plainly been opened for a live outage, @Claude moves straight to `incident-investigate` without anyone asking; when a question was asked, it hands off as well; otherwise it waits. Before that choice, on its first turn in a new incident or alerts channel, Claude reads the shared oncall memory, selects the team that owns the problem and posts a single short "what's broken / what I can reach" message. Channels already configured as a team's monitoring channel are excluded. This automatic, once-per-channel step is the `incident-init` skill of Anthropic's claude-tag-oncall plugin.